A marketing lead drafting a landing page wants to say the product is "faster than" a competitor and needs to know her company's house rules first. In the product-legal plugin from Anthropic's claude-for-legal repository, those rules live in the Marketing claims section of the practice profile that the cold-start interview writes:

```markdown
**Reviewer:** [product counsel / separate marketing legal]
**Comparative claims:** [allowed with substantiation / discouraged / never]
**Substantiation standard:** [what's required before a claim ships]
**Common rejected claims:** [patterns from seed docs — "always-on", "guaranteed", unqualified superlatives]
```

The fields tell her who reviews copy, how comparative claims are treated, what support a claim needs before shipping, and which patterns were commonly rejected in the seed documents, which are past launch reviews. The substantiation standard and comparative-claims posture drive how `/marketing-claims-review` flags marketing copy.